Every hive-care question sent to a beekeeping supplier's chat assistant now ends in an error. The backend runs on a self-managed kubeadm cluster and reaches the Claude API through Workload Identity Federation (WIF), which trades the pod's Kubernetes service account token for an Anthropic access token. The developer catches the exception and searches the response body for a hint about what went wrong.

No hint is there. A rejected exchange can return a `401` `authentication_error` whose message reads only `Authentication failed`, and that response does not give the reason for the denial. The reason is recorded in the Claude Console, on the authentication history page, which is the history tab of Workload identity:

```
https://platform.claude.com/keys/workload-identity?tab=history
```

Reading the deny reason there comes before any further troubleshooting of the failed exchange.